**Writing a parser for the Claude Tag domain listing. What does the top level of the response look like?**

List Bundle Domains, the beta Claude API organization endpoint at `GET /v1/organizations/claude_tag/bundles/{bundle_id}/domains`, returns an object with two fields. The first is `data`, an array of `BetaClaudeTagBundleDomain` objects. It holds the Bundle Domains on the current page, with the newest first. The second is `next_page`, which is either a string or null: a string is the cursor for fetching the following page, and null means you have reached the last one. Your parser should therefore treat `next_page` as nullable and read the entries from `data`, not from the root of the JSON.